**`allowed_domains` with a bare domain under a wildcard host**

`allowed_domains` set to `example.com` on a web tool passes the check at session creation in Claude Managed Agents (beta) when the `limited` environment's `allowed_hosts` holds only `*.example.com`. The check counts `example.com` as within the wildcard, so the session is created. The tool nevertheless returns nothing from `example.com` itself, because the wildcard entry matches subdomains and not the bare domain.